**I fixed the folder permissions for our status line script and no new error has appeared in `main.log`. Can I take that as proof it's fixed?**

No. Claude Desktop on third-party (3P) doesn't write a log entry for every status line failure of the same kind, so a repeat of the problem may leave no fresh trace in `main.log`. The status line is the single line of organization text that your installed program prints above the message box. When you troubleshoot it through the log, restart Claude Desktop after each fix, open a session, and then search `main.log` in the logs directory for `sessionStatusLine` again. Change one thing, restart, and reread the entries before you try the next change.